**Q: If my MCP server loses its webhook subscription store in a crash, are my clients' subscriptions broken for good? Should I persist everything?**

It depends on the TTLs you grant. SEP-3415 (MCP Events extension, created 2026-10-05) does not require webhook subscription state to be durable when the granted TTLs are short. If the state is lost, clients create it again on their next refresh, which is a repeat call to `events/subscribe`. The client's persisted cursor, the opaque server-defined marker used to resume, covers the gap for event types backed by a durable upstream. Note that condition, since the cursor's coverage is tied to the upstream being durable. The exception is a server that grants no-expiry subscriptions, which would need this state to be durable.